**How do I tell custom roles from Anthropic's own in `anthropic_rbac_roles`? Is "not built-in" a safe test for custom?**

Look at each item's `source` attribute, and avoid that shortcut. In the Anthropic Terraform provider's `anthropic_rbac_roles` data source, `source` says whether an RBAC Role is built-in or custom, and it does so through two nested read-only attributes, `built_in` and `custom`. The provider's documentation carries this warning: "More values of `type` may be added, so do not treat every role that is not `built_in` as `custom`." A role of some later-added type would be neither, and logic that infers custom from the absence of `built_in` would mislabel it. To identify custom roles, check the `custom` attribute itself.